**Q: We already have our target accounts. My understanding is that Crossbeam Skills for Claude can order them by how much partner activity surrounds each one. Correct?**

That is correct. The `ecosystem-powered-pipeline-prioritization` skill in the Crossbeam Skills plugin, listed in the Claude marketplace, works from a configured list of accounts. First it scans those accounts for Crossbeam ecosystem intelligence and signals, which cover partner deal activity, overlap populations and recent partner movements. It then ranks the accounts by signal strength. Your target accounts need to be in the configured list, since that list is what the skill scans.